**The `!status` note in Claude Tag**

The note that `@Claude !status` returns opens with a heading saying whether it covers this thread, this channel, or this DM. Claude's status in that place follows. An example from a thread:

```text
Claude in this thread
I'm still working in this thread (started 6m ago).
• Muted: no (mute with `!mute`)
```

The note doesn't quote the conversation or say what Claude is working on. Claude Tag shows it only to the person who ran the command.